`text kept · enter to send` or `dictation stopped` in the Claude Code terminal footer means that dictated words still in the prompt have not been sent. Press `Enter` to send them. In tap mode (tap to start recording, tap to send), you can resume the recording to add more: if you haven't edited the words, put the cursor at their end and tap `Space`. Before v2.1.332, a tap-mode recording stopped after 15 seconds with no recognized words or after two minutes, and Claude Code then sent any transcript of three or more words.